The scaffold density cap in the math reference of Anthropic's `k12-lesson-differentiation` skill limits embedded scaffolds to 1–2 per problem. An embedded scaffold is one printed on every problem, such as an organizer, a sentence support or hint text, and only this type counts. Header-level supports, meaning a vocabulary box or sentence supports at the top of the worksheet, fall outside the cap. Teacher-side supports, such as manipulatives on request or conferring prompts, are also excluded from the count.